Environments endpoints in Claude Managed Agents (beta) are limited to 60 requests per minute (RPM) per organization, and at most 5 requests can be concurrent. The limit covers all operations, with no separate allowance for creates and other calls. SDK methods such as `client.beta.environments.create` and `client.beta.environments.list` in Python and TypeScript are therefore subject to the same 60 RPM and 5 concurrent caps.